Anthropic's Founder's Playbook identifies "the deepest form of lock-in" as the point where customers do not just use a startup's product but build on top of it. Lock-in here means workflow lock-in, the embedding of a product in customers' operations that makes it harder to leave. The guide says Claude Code can build the APIs, webhooks and SDKs that let customers do this building.